Letting a whole Kubernetes namespace share a single Anthropic service account is possible in Claude Workload Identity Federation (WIF), using a value like `system:serviceaccount:inference:*`. The trailing asterisk requests prefix matching on the token's `sub` claim, so every service account under `inference` qualifies. Unless that sharing is intended for each of them, choose a more specific value such as `system:serviceaccount:inference:inference-worker`. Either string is set in the federation rule's `subject_prefix` field.